Amara coordinates the curriculum for an engineering program. Her university provides staff with a chatbot from another vendor, and she assumes that training from Anthropic would be useless without a Claude account. She nearly drops the idea of enrolling her lecturers.

She can go ahead. The Claude Academy course Teaching AI Fluency makes two recommendations here. Learners should have active teaching or curriculum development responsibilities, which Amara and her lecturers do. They should also have access to an AI chat tool for hands-on practice. The examples in the course use Claude.ai, but any chatbot will work, so the university's existing tool is enough. Her lecturers can follow the Claude.ai examples and do their hands-on practice in the chatbot they already have.